Effective agent sandboxing, according to Anthropic's October 8, 2025 article on Claude Code, requires both filesystem isolation (access limited to specific directories) and network isolation (connections limited to approved servers). Without network isolation, a compromised agent could exfiltrate sensitive files such as SSH keys. Without filesystem isolation, a compromised agent could easily escape the sandbox and gain network access. Anthropic uses the two techniques together to provide a safer agentic experience for Claude Code users.